Reading three separate digests (chat, tasks and numbers) leaves Owen, a sales operations manager, to work out for himself which items are really the same issue. He wants one list that puts the important things first and joins related pieces.

A daily briefing created in Cowork, the workspace in Claude that connects to his tools, has that shape. It is structured and organized by priority, and where relevant it synthesizes context from several platforms into a single item.

For instance, one entry might report that pipeline velocity is down 15% this week and point to a related #sales thread in Slack about two deals slipping to next quarter. Another might note that a colleague tagged him about a vendor contract renewal and relate it to his Notion task due Friday. Owen gets this by connecting his sources and requesting the briefing in Cowork.